Knowing that a user is in the waiting room, or that the meeting's status has changed, requires the events `onUserIsInWaitingRoom` and `onMeetingStatus` when an app uses the full-page Client View of the Zoom Meeting SDK for Web. Arrivals and departures come through `onUserJoin` and `onUserLeave`. According to the Meeting SDK web reference in the Zoom plugin of Anthropic's knowledge-work-plugins repository, all four are subscribed to with one function, `ZoomMtg.inMeetingServiceListener`.

```javascript
// Waiting room
ZoomMtg.inMeetingServiceListener('onUserIsInWaitingRoom', (data) => {
  console.log('User in waiting room:', data);
});

// Meeting status changes
ZoomMtg.inMeetingServiceListener('onMeetingStatus', (data) => {
  console.log('Meeting status:', data);
});
```